A finance analyst at a logistics company has to forecast next year's AI costs and has started by multiplying the number of employees by a flat price. That method captures only one part of a typical Claude Enterprise bill. Under a typical Enterprise agreement, the organization pays two things: a platform fee per member, and pooled consumption measured in tokens, the small chunks of text that Claude counts as it reads input and writes responses. The headcount calculation covers the platform fee, so her forecast needs a second line for consumption, which depends on how much people actually use Claude. Because this describes the typical agreement, she should also pull the company's own contract before finalizing anything. The contract is the source of truth for her company's billing terms.